**I've always assumed the folder layout of a Claude Code plugin is purely cosmetic and can't affect speed. True?**

Not according to `component-patterns.md`, a reference in the plugin-dev plugin's plugin-structure skill. Its performance advice says to avoid deep directory nesting because it impacts discovery time. Discovery is the phase at Claude Code startup when it looks through default and custom paths to find a plugin's components. The reference also recommends minimizing custom paths and using the defaults when possible. Custom paths are directories listed in the `plugin.json` manifest, like these:

```json
{
  "commands": [
    "./commands/ci",
    "./commands/deployment",
    "./commands/management"
  ]
}
```

Its third performance point is to keep configurations small, since large configs slow loading.